**Running a Claude Code goal from one shell command**

To have Claude bring a changelog up to date with no interactive session, you need a condition to work toward, permission to edit files, and a non-interactive run. Claude Code supplies these through `/goal`, auto mode (which approves tool calls without per-tool prompts), and the `-p` flag:

```bash
claude -p "/goal CHANGELOG.md has an entry for every PR merged this week" --permission-mode auto
```

The loop of turns runs inside that one invocation. Pressing Ctrl+C interrupts the process and halts the goal early.